**Q: How many supports can go on one task in a `k12-lesson-differentiation` social studies worksheet, and does the vocab box count?**

A: The limit is 1–2 embedded scaffolds per task, and the vocabulary box does not count. Anthropic's social studies reference for the skill calls this the scaffold density cap and marks it "DO NOT EXCEED." Embedded scaffolds are those printed directly on the task, such as an organizer, a sentence support or an annotation prompt, and they count toward the cap. Header-level features, such as a vocabulary box or sentence supports at the top of the worksheet, do not. Teacher-side tools, such as tiered texts available on request and conferring prompts, are also excluded.